**The Succeeded status**

**Succeeded**, for a run of a Claude Code cloud scheduled task (formerly a routine, in research preview), means that the session ended without Claude Code reporting a failure. It doesn't confirm that the prompt's work got done. Blocked network requests, missing connector tools, and work Claude couldn't complete are recorded in the run's transcript, and the row under **History** on the task's detail page doesn't reflect them.